# Questions and answers: what happens when an AI application connects to an MCP server

*Which part of the application handles the connection?*

In the Model Context Protocol (MCP), the AI application has an MCP client manager. It connects to the configured servers and keeps the capabilities it discovers for later. With that record, the application works out which servers can supply tools, resources or prompts and whether they offer real-time updates.

*Does Python code need a separate discovery step?*

With the MCP Python SDK it does not, because discovery takes place as the client connects. Afterwards the results can be read from the client object, as this pseudo-code shows:

```python
# Pseudo Code
async with Client(stdio_client(server_config)) as client:
    if client.server_capabilities.tools:
        app.register_mcp_server(client, supports_tools=True)
    app.set_server_ready(client)
```

*What does a discovery request look like as JSON-RPC?*

In protocol version `2026-07-28`, the method is `server/discover`, and `_meta` is the only thing its params need:

```json
{"jsonrpc": "2.0", "id": 1, "method": "server/discover", "params": {"_meta": {"io.modelcontextprotocol/protocolVersion": "2026-07-28", "io.modelcontextprotocol/clientInfo": {"name": "example-client", "version": "1.0.0"}, "io.modelcontextprotocol/clientCapabilities": {"elicitation": {}}}}}
```

*Why does that request mention `elicitation`?*

Elicitation is the feature that lets servers ask users for more information. By placing `"elicitation": {}` in `io.modelcontextprotocol/clientCapabilities`, the client states that it is able to collect additional input from the user when the server asks for it.

*What comes after the check on `client.server_capabilities.tools`?*

The check shows only that the server supports tools. To learn which ones it has, the client sends `tools/list` with the same standard `_meta` fields, before attempting to use any tool. The result has a `tools` array whose entries give a `name`, `title`, `description` and `inputSchema`.